`versions_deleted` is an optional, nullable number on the `claude_skill_deleted` activity in the Claude Compliance API feed, `GET /v1/compliance/activities`. It is set when deleting a skill also removed that skill's versions in the same request, which is the public API's cascading skill delete. In that case the single deletion activity serves as a consolidated record of what went with the skill, and the feed does not write one version-deleted activity per version. The record can be reconciled against earlier version-created records.